The value `sk-ant-api03-R2D...igAA` is a shortened rendering of an API key, with leading characters and trailing characters separated by three dots. It appears in the example HTTP 200 response for turning a disabled Claude API key back on with `POST /v1/organizations/api_keys/{api_key_id}/enable` (Enable API Key). The field of the returned `APIKey` object that holds this abbreviated form is named `partial_key_hint`.